`release-gate.sh` is a sample Claude Code `PreToolUse` hook that gives each MCP deployment tool its own rule. It allows `mcp__deploy-dev__release` with no approval. It asks on `mcp__deploy-staging__release`, except for a pipeline release from main, which it allows. It allows `mcp__deploy-prod__release` only when the change system shows the supplied ticket as approved for that exact version. Any release tool without a rule is denied. The gate depends on the agent having no way to write to the approval records that the script reads.